**Q: My frames are already split into Y, U and V planes. I believe the Zoom Video SDK for Linux can send them that way without me merging them first. True?**

True. `IZoomVideoSDKVideoSender`, the raw video sender, overloads `sendVideoFrame` in two ways, as shown in the Linux API reference of the Zoom plugin for Claude (`anthropics/knowledge-work-plugins`). One overload accepts a single `frameBuffer`; the other accepts separate `yBuffer`, `uBuffer` and `vBuffer` planes. After the buffers, both take the same parameters: `width`, `height`, `frameLength` and `rotation`. Both return a `ZoomVideoSDKErrors` code.

```cpp
class IZoomVideoSDKVideoSender {
public:
    virtual ZoomVideoSDKErrors sendVideoFrame(char* frameBuffer,
                                             int width, int height,
                                             int frameLength,
                                             int rotation) = 0;
    // Alternative with Y, U, V planes
    virtual ZoomVideoSDKErrors sendVideoFrame(char* yBuffer, char* uBuffer, char* vBuffer,
                                             int width, int height,
                                             int frameLength,
                                             int rotation) = 0;
};
```